**Q: Would `top_p` of 0.9 have been OK together with extended thinking after the May 2025 Claude API update?**

No, 0.9 fell outside the range that update allowed. The May 22, 2025 release let you set `top_p`, the Messages API's nucleus sampling parameter, while extended thinking was enabled, with values between 0.95 and 1.

A setting such as 0.97 was inside that window, and 0.9 was below it. The two values from the same day's default change also fit: the new default of 0.99, and the previous default of 0.999, which you could set explicitly to revert that change.